Running Cowork in the cloud outside unified Claude falls outside HIPAA scope on Claude Enterprise, while a local Cowork session in Claude Desktop, called Cowork (local mode), falls inside it. Also inside are chat, unified Claude, Remote Control, cloud-run scheduled tasks, Claude Code cloud sessions, and local Claude Code sessions, called Claude Code (local mode). The organization setting that draws this boundary is the unified HIPAA configuration, which restricts features in the included products as well.